The `study-plan` skill of Anthropic's claude-for-legal Law Student plugin tells Claude to collect plan inputs one at a time and to wait for each answer, under the rule "Ask and wait." The inputs are the exam date, the subjects to cover, the strongest and weakest subjects, realistic hours per week, life context, preferred study methods and days off per week. Before the plan is written, Claude is to summarize it in prose, confirm it with the student and adjust it based on the answer.